**Q: I added a connector for Claude Tag ten minutes ago, went back to my Slack thread, and Claude answered "I can't reach…". I assume old threads can never use new connectors and I have to abandon this one?**

You can keep the thread. A Slack thread that was already running isn't told about a connector added after it started, so Claude doesn't know the service is available and may say it can't reach it. The connector does work in that thread if your request names the service. Ask Claude to use the service by name, or start a fresh thread and test there. If it fails either way, check at `claude.ai/admin-settings/claude-tag` that the connector applies to the channel.